**Q: I'm fairly new to Anthropic's `ant` CLI. How can I see which environment variables it reads? And if I ask for a list as YAML, what shape comes back?**

Version 2.17.0 of the `ant` CLI, released on 2026-12-07, addressed both. It began listing environment variables in `--help` and in the man page:

```bash
ant --help
```

For YAML output, that release began printing lists as one YAML list when you pass `--format yaml`, so a script can parse the results as a single list. Version 2.17.0 also added a `user_profile_ids` filter for listing workspaces. Releases before 2.17.0 predate these three changes.